**Which AWS permissions the proxy needs**

An infrastructure administrator is writing the IAM policy for a VM that runs Claude Code's self-hosted Agent Proxy. The proxy will fetch tokens from AWS Secrets Manager, and reusing a broad existing role looks like the quickest route.

On a VM, the proxy reads secrets as the instance profile, unless another source supplies an identity. In Kubernetes, the proxy's pod gets its own IAM role through EKS Pod Identity or IAM roles for service accounts (IRSA).

That identity needs `secretsmanager:GetSecretValue` on those secrets alone, and `kms:Decrypt` on a customer managed key. The broad role is a poor fit because any process on the VM can use the identity. For `aws-secretsmanager:` material, the setting in the secrets file that points an entry at Secrets Manager, she grants it nothing else.